Mechanics using a car-diagnostics assistant on Claude Fable 5.1 sometimes mistype the mileage. The app lets them correct it and quietly overwrites the original message in the history. Requests after such a correction have started returning 400 errors.

Claude Fable 5.1 has preserved thinking. On these models, a change to `system`, `tools`, or an earlier message can make the thinking after that point invalid. The Claude API request then fails the prefix check and can be rejected with a 400.

The fix is an append-only conversation. The wrong mileage stays where it was sent, and the correction goes at the end as a new message:

```json
{
  "role": "user",
  "content": [
    { "type": "text", "text": "Correction: the mileage is 84,000, not 48,000." }
  ]
}
```

That message also has to remain in every later request, unchanged.